Consider a company with two organizations on Claude Platform: one for its own team and one that handles traffic from customers to whom it offers Enterprise Frontier Safeguards (beta). Only the second falls under a different set of rules for recording Anthropic personnel access to covered data. The same is true on Claude Platform on AWS and on Claude Models on Google Cloud (Anthropic managed). To learn which organizations and workspaces have that recording, the company asks its Anthropic account team about Access Transparency.